**If I enable web search in the Claude API, do I have to run a loop for every search Claude wants to make?**

No. `web_search` is a server-executed tool, meaning Anthropic runs it, and such tools have their own loop inside Anthropic's infrastructure. One request from your app can set off several web searches, or several code executions if you enabled `code_execution`, before any response returns. Inside that loop Claude runs a search, reads what came back, decides whether another search is needed, and keeps going until it has enough. Your application takes no part in those iterations. It gets pulled back in mainly when the loop pauses or when Claude also calls a tool that your own code runs.